**Missing iOS Simulator tools and the managed strict sandbox**

On Claude Desktop v5.1231.0 or later, Claude's iOS Simulator tools can be off when an organization's managed settings enable the Claude Code sandbox and also disallow retries outside it. An administrator creates that state, called strict sandbox mode, by deploying two keys together in `managed-settings.json`: `sandbox.enabled` as `true` and `sandbox.allowUnsandboxedCommands` as `false`.

```json
{"sandbox": {"enabled": true, "allowUnsandboxedCommands": false}}
```